**One CRM of record (Small Business plugin)**

"One CRM of record" is a rule in `small-business/shared/crm-of-record.md`, a shared file of Anthropic's Small Business plugin in the GitHub repository anthropics/knowledge-work-plugins. It holds that a business has one CRM (customer relationship management system) and that the plugin's skills read that one, not two blended together. The plugin applies the same rule to the ledger. The stated reason is practical: merging two CRMs produces duplicate contacts, double-counted pipeline and a call list with the same person on it twice.